**Q: For Claude Code's model-switch hooks, does the matcher look at the model I'm leaving? I set it that way and it fires at the wrong time.**

It looks at the destination. On both `PreModelSwitch` and `PostModelSwitch`, the matcher, which is the hook's filter, is compared with the canonical name of the model that the session switches to. Write the name of the incoming model, not the outgoing one.

A few example values show the range:

- `claude-opus-5` matches a switch to that one model.
- `claude-opus-4-6|claude-opus-5` matches a switch to either of the two.
- `.*opus.*` is a regular expression for any canonical name containing `opus`.

Leave the matcher out if you want Claude Code to run the hook on every occurrence of the event, whichever model comes next.